Kenji, who owns his company's GitHub organization, pauses halfway through an app install. His team only asked for Claude to review pull requests, and the list of permissions on GitHub's approval screen looks longer than that job should need.

His reading is correct, and the longer list is expected. Code Review works through the Claude GitHub App, and the permission set that this app requests is broader than a review uses. The set is shared by other Claude features, such as GitHub Actions, so the list on the screen describes the app as a whole and not a single review.

Approving the requested permissions is part of installing the app. On the same install page, Kenji also chooses which repositories the app can access, and only those repositories are listed in Code Review's **Add a repository** dialog on claude.ai.